# Troubleshooting: Claude Code refuses prompts after server-managed settings are turned on

**Symptom.** Developers have a saved claude.ai login, their machines carry a managed settings file or MDM policy with an `apiKeyHelper`, and Claude Code v2.1.314 or later refuses their prompts. The problem appears once the organization's server-managed settings are active. Those are the settings that Claude for Teams and Claude for Enterprise Owners publish from the claude.ai console.

**Cause.** By default, Claude Code selects one managed source by rank, and server-managed settings outrank settings deployed to the device. `apiKeyHelper` is a credential key that is read only from the selected source. With the server-managed settings selected, the helper in the machine's file or policy isn't in effect.

A related rule affects the routing variables in the machine's `env` block. When a source pairs routing variables with a selected-source-only credential key, such as `apiKeyHelper` or `otelHeadersHelper`, the variables are contributed only if that source wins the selection.

**Confirm it.** Run `/status` to see which managed source is active. The refusal happens in a session that would use a saved claude.ai login, and only when both conditions are true:

1. The machine's file or policy turns on a cloud provider, or any source sets an API address that isn't Anthropic's.
2. The server-managed settings contain no helper and don't name Anthropic's API address.

If either condition is false, this refusal doesn't apply. The behavior requires v2.1.314 or later.

**Fix.** Any one of these clears the refusal:

- Keep the helper and its API address in effect.
- Name Anthropic's API address in the server-managed settings.
- Remove the helper from the machine's policy.